**Worked example: checking an answer that draws on two documents**

A kitchen appliance store's app sends questions to Claude through the Claude API with citations enabled, so answers include quotes from the store's documents and the location of each quote. A customer asks, "My opened blender broke after a month. Can I still return it, or is it covered?" The app sends two plain-text documents: the returns policy first and the warranty second.

Claude's answer makes two claims, each with its own citation. For plain text, a citation has `"type": "char_location"` and the fields `cited_text`, `document_index`, `document_title`, `start_char_index` and `end_char_index`. The check needs two of them.

**Find the document.** The `document_index` field numbers documents in the order they were sent, from 0. An index of 0 therefore means the returns policy, and 1 means the warranty.

**Compare the words.**

| `document_index` | Claude says | `cited_text` says |
|---|---|---|
| 0 | "You can return an opened blender only within 15 days." | "Opened blenders can be returned within 15 days." |
| 1 | "The blender's motor is covered for two years." | "The motor is covered for two years." |

The right-hand column is real text, since the API lifts `cited_text` straight out of the document. The middle column is Claude's own phrasing, which can be wrong even with a quote beside it. In both rows the two agree, so the answer holds up. Had Claude written "within 30 days" next to the 15-day quote, the error would be in Claude's wording, and either the customer or the store could have caught it by reading the quote.